Building on the Messages API involves a trade. The developer writes the agent loop personally, runs the agent's tools, and runs the infrastructure. What comes back in exchange is control: among Claude's three build paths, the Messages API leaves more of it with the developer than the Claude Agent SDK does, and more than Claude Managed Agents does. Both of those alternatives supply the loop and tool execution, and Claude Managed Agents has Anthropic host the runtime as well.